To obtain the actual content of an artifact version for compliance purposes, a caller of the Claude Compliance API sends a GET request whose path contains that version's ID and ends in `/content`. The ID goes where `{artifact_version_id}` appears below. In the API reference, this operation is titled "Download artifact content".

```
GET /v1/compliance/apps/artifacts/{artifact_version_id}/content
```